While troubleshooting, a site reliability engineer wants the fingerprint of a certificate that her team archived last month on an MCP tunnel. Her usual listing call no longer shows it, and she suspects that the record is gone.

The cause is a default. List Tunnel Certificates, the deprecated Admin API beta endpoint, leaves archived certificates out unless asked. The optional boolean query parameter `include_archived` is `false` by default, and setting it brings archived entries into the results:

```bash
curl "https://api.anthropic.com/v1/organizations/tunnels/$TUNNEL_ID/certificates?include_archived=true" \
    -H 'anthropic-beta: mcp-tunnels-2026-05-19' \
    -H "Authorization: Bearer $ANTHROPIC_API_KEY"
```

This call works for existing integrations with the `org:manage_tunnels` scope during the migration window only. Afterward the endpoint will be removed, and `/v1/tunnels` on the Claude API replaces it.